**`after_id`, `before_id` and `limit` on List Models**

`after_id`, `before_id` and `limit` are optional query parameters that control pagination on the Claude API's List Models endpoint, `GET /v1/models`. The first two are cursors, meaning object IDs that mark a position in the list. `after_id` returns the page immediately after the given object, and `before_id` returns the page immediately before it. `limit` sets the number of items per page, with a default of `20` and a range of `1` to `1000`.

```bash
curl "https://api.anthropic.com/v1/models?limit=50&after_id=claude-opus-5-5" \
    -H 'anthropic-version: 2026-10-21' \
    -H "Authorization: Bearer $ANTHROPIC_API_KEY"
```